The `(event_id, index)` pair is the map key in the manual pattern for Claude Managed Agents event deltas (beta). Preview text lives in a temporary map under that key, the buffered event counts as the record, and the client reconciles the two for each model request. This pattern works in every language and suits custom bookkeeping. Where nothing custom is needed, each SDK that supports event deltas includes an accumulator helper that tracks `index` (`Index` in C# and Go) for you.